**Q: Where does the `ant` binary end up after `go install`? I assumed it would be runnable right away.**

It lands in `$(go env GOPATH)/bin`, and you can run it by name once that directory is on your `PATH`. The full sequence for installing `ant`, Anthropic's CLI for the Claude API, from source is the install command, which requires Go 1.26.11 or later, followed by the `PATH` change:

```bash
go install github.com/anthropics/anthropic-cli/v2/cmd/ant@latest
export PATH="$PATH:$(go env GOPATH)/bin"
```

The second line is needed only when the directory isn't on `PATH` already. It appends Go's bin directory to your existing `PATH`, after which commands such as `ant auth login` can be found by your shell.